Something odd happened after a developer extended the eval harness for an airport-lounge FAQ assistant. The report used to show the `train_score` figure taken from `summary.json`. Once the harness also began writing `train_score` into individual test cases, edits to the summary figure stopped having any effect.

This follows a rendering rule of Claude Platform's hillclimb report. A figure that exists once per variant (one version under comparison) reaches the report through `variants[].metrics`, and a `train_score` pulled from `summary.json` is a typical use. The field works only as a fallback: it applies when the metric never appears in any example's `scores`. As soon as the metric appears per row, the per-variant value is ignored and the aggregate is computed from `examples[].results`.

The developer has a choice. Removing `train_score` from all example `scores` brings the summary figure back, and keeping the per-row values means accepting the computed aggregate.